Lucía manages Claude Code for a retail analytics group on Google Cloud's Agent Platform. She shortened a model ID when adding it to the list of permitted models, dropping the date at the end, and the entry doesn't match what Claude Code requests.

On Agent Platform, when the model ID that Claude Code requests carries an `@` date, the entry in the `availableModels` allowlist must include that date. For a request to `claude-sonnet-4-5@20250929`, the entry `claude-sonnet-4-5` alone doesn't match. Changing `availableModelsMatch` won't help, since the undated entry fails to match under either of its settings. The fix is to list the ID in full, `@` date included.

That example ID shows the format only. Sonnet 4.5 has retired on Agent Platform and requests to it fail, so Lucía should replace it with a newer model wherever her configuration names it, including the allowlist.